Terms come first, and eligibility checks and workspaces come after. That sequence describes an extra piece of Claude API user profile setup: you accept terms covering the traffic of your end customers (customers using Claude through your product or platform), and afterward you determine which of them are eligible and divide your traffic into workspaces. The work is required when you offer those customers zero data retention (ZDR) in promptable offerings on certain models.